Every model call fails on a self-hosted Claude Managed Agents server if the provider or a proxy refuses `metadata.user_id`, because that field can't be turned off. This concerns the `anthropic` and `foundry` providers and the `gateway` provider with `format: anthropic-messages`. What you can change is the value: by default it is the label `cma-server`, and you can replace it with one identifier of your choice, which is used for all calls and printed in the startup log. The setting for that is `inference.metadata.user_id` (`CMA_INFERENCE__METADATA__USER_ID`).